Encapsulated classes work as schemas for Claude structured outputs in Java. The Claude Java SDK excludes `private` fields by default, but it turns `public` getters into properties and names each one after its getter, the way `getMyValue()` produces `"myValue"`. In the class below, `getCity()` follows that convention and gives `"city"`. The method `population()` doesn't follow it, so it carries the Jackson annotation `@JsonProperty`.

```java
static class Place {
    private String city;
    private int population;

    public String getCity() { return city; }

    @JsonProperty
    public int population() { return population; }
}
```